**Handling any number of tool calls per Claude response in Python**

An agent on `claude-opus-5-6` might receive several tool requests in one Claude API reply, and all of their answers belong in one user message. To satisfy both points, filter the reply's content for `"tool_use"` blocks, execute each using its `name` and `input`, and wrap every output with the matching `block.id`. Record the reply, then the collected answers, then request the next turn. The accumulator for those answers is the `tool_results` list. The Python SDK code shows one loop pass, with `run_tool` as your executor, `client` as the Anthropic client, and `tools` as the definitions.

```python
tool_results = []
for block in response.content:
    if block.type == "tool_use":
        result = run_tool(block.name, block.input)
        tool_results.append(
            {
                "type": "tool_result",
                "tool_use_id": block.id,
                "content": json.dumps(result),
            }
        )

messages.append({"role": "assistant", "content": response.content})
messages.append({"role": "user", "content": tool_results})

response = client.messages.create(
    model="claude-opus-5-6",
    max_tokens=1024,
    tools=tools,
    messages=messages,
)
```